**Building blocks for a typed message thread module in Python**

Before writing retry logic for message threads (Claude Messages API, beta `message-threads-2026-08-12`), it helps to define the small pieces. A thread holds a conversation server-side for a short time: a create request starts it, and continue requests extend it.

```python
import anthropic
from anthropic.types.beta import BetaMessage, BetaMessageParam

client = anthropic.Anthropic()
SYSTEM = "You are a support agent for Acme. Keep replies short."

def create_thread(history: list[BetaMessageParam], new_messages: list[BetaMessageParam]) -> BetaMessage:
    return client.beta.messages.create(
        model="claude-opus-5-6", max_tokens=16000, cache_control={"type": "ephemeral"},
        system=SYSTEM,
        messages=history + new_messages,
        thread={"type": "create"},
        betas=["message-threads-2026-08-12"],
    )

def continue_thread(previous_id: str, new_messages: list[BetaMessageParam]) -> BetaMessage:
    return client.beta.messages.create(
        model="claude-opus-5-6", max_tokens=16000, cache_control={"type": "ephemeral"},
        messages=new_messages,
        thread={"type": "continue", "previous_message_id": previous_id},
        betas=["message-threads-2026-08-12"],
    )

def error_code(e: anthropic.APIStatusError) -> object:
    body = e.body if isinstance(e.body, dict) else {}
    return ((body.get("error") or {}).get("details") or {}).get("error_code")
```

The imports are from `anthropic.types.beta`, matching the beta client method. Messages that you send or keep are `BetaMessageParam` values, and the reply is a `BetaMessage`.

The two signatures show the contrast between the request forms. `create_thread` needs the stored history and sends it along with the system prompt. `continue_thread` needs only the latest response id and the new messages, and it passes no `system` and no `tools`. The fixed fields are the same in both functions: `model="claude-opus-5-6"`, `max_tokens=16000` and `cache_control={"type": "ephemeral"}`.

`error_code` reads `error.details.error_code`, where the API reports conditions such as `thread_not_found`. It checks that the body is a dict and substitutes `{}` for a missing or empty level, so the caller receives either the code or `None`. The surrounding turn function uses that value to choose among replaying, dropping the thread and raising the error.